Buried in an auto-repair diagnostics app is a constant that prices every reused prompt token at one tenth of the input rate. It was written for Claude Haiku 5.5. Since the app added other models, its cost reports have been off.

Prompt caching charges a cache read, the reuse of cached prompt content, as a share of the base input price, and that share varies by model:

- **10%:** Claude Haiku 5.5
- **5%:** Claude Opus 5.6, Claude Opus 5.5, Claude Sonnet 5.6, Claude Sonnet 5.5
- **2.5%:** Claude Fable 5.2, Claude Fable 5.1, Claude Mythos 5.2, Claude Mythos 5.1

A per-model lookup should replace the constant. Claude Sonnet 5.6's $2 input price gives $0.10 per million tokens read from cache. Claude Haiku 5.5 reads cost $0.01 for prompts up to 100,000 tokens and $0.05 for longer prompts.